**Attaching a redemption mode to a refusal's credit token**

To choose a redemption mode for the credit token from a refusal, a Claude Messages API request wraps it in an object with `token` (minimum length 1, maximum 2048) and `mode`. Wrapping alone changes nothing, because a mode-less object behaves like the plain string: each means `strict`. Only the plain string is accepted unless the request sends `anthropic-beta: fallback-credit-2026-07-01`, the beta header that enables the object form of `fallback_credit_token`. With that header, these two values are equivalent:

```json
{"fallback_credit_token": "<token>"}
```

```json
{"fallback_credit_token": {"token": "<token>"}}
```